Setting up a scheduled pipeline for a coworking brand, a developer has to decide which items go in the shared settings and which go in each job. Every building is a child organization with a Claude-based room-booking assistant, and the pipeline checks that Anthropic's access records stay unaltered.

For the Access Transparency transparency log, a beta feature of the Compliance API for eligible customers, the split is as follows:

- **Shared:** the parent-organization key, which reads any enrolled child's log when the request passes `organization_id`.
- **Per building:** the verification run and its state, because each child has its own log, origin string, and saved checkpoint (a signed statement of the log's contents).

With Anthropic's verifier `axt-verify`, the key lives in `ANTHROPIC_COMPLIANCE_ACCESS_KEY`, while each job gets its own `--org` value and `--state` file. A state file from another origin ends the run with exit status `2`.